**Handling rate limits and timeouts locally, passing other errors up (Rust)**

Suppose a Rust function should print Claude's reply, log rate limits and timeouts, and hand every other failure to its caller. In the Claude API Rust SDK this takes four match arms. The rate-limit case is an API error whose `kind()` equals `ApiErrorKind::RateLimit`, and the timeout case is the `CallError::Timeout` variant.

```rust
use anthropic::{ApiErrorKind, CallError};

let result = client.messages().create(params).await;
match result {
    Ok(message) => println!("{}", message.text()),
    Err(CallError::Api(error)) if error.kind() == ApiErrorKind::RateLimit => {
        eprintln!("Rate limited: {error}");
    }
    Err(CallError::Timeout(error)) => eprintln!("Timed out: {error}"),
    Err(error) => return Err(error.into()),
}
```